Priyanka is modernizing an older GitHub workflow that runs Claude on her mobile app's repository. She has switched the action from `@beta` to `@v1` in the `uses` line, and now she is looking at a leftover line that told the beta how to operate. She can't work out what its new value should be.

There is no new value to find. In the upgrade of the Claude Code GitHub Action (`anthropics/claude-code-action`, which runs Claude Code inside workflows) from beta to v1, the `mode` input is simply removed, because v1 detects the mode automatically. Priyanka deletes the `mode` key from the step's `with:` block. The remaining upgrade steps still apply: `direct_prompt` is replaced with `prompt`, and CLI options such as `max_turns` and `model` move into `claude_args`.